**One sign-in method for every connector on a Claude Enterprise role**

Suppose an admin wants a custom role in a Claude Enterprise organization to connect through the identity provider on all connectors, including ones the organization adds in the future, with a single connector left on personal sign-in. The admin sets the default once, to Managed authorization (beta), and overrides that one connector to Individually. The reverse arrangement works too. The place for this default is the All connectors row at the top of the role's Connectors tab, in Organization settings > Roles.